**Briefing for organization admins: Claude Code 2.1.280**

This briefing covers five changes in Claude Code 2.1.280 that administrators are likely to notice or be asked about.

*Default model.* Members on Team Standard, and individuals on Pro, moved from Sonnet to Opus as their default model. The change made these two plans match Max, Team Premium and Enterprise.

*Routines setting.* For Claude Code on the web, the admin on/off setting for Routines was relocated. It now lives under Admin settings → Capabilities → Remote sessions, and the Claude Code admin page links to it.

*Plugin marketplaces.* A marketplace whose name imitates a reserved marketplace name is refused when someone tries to add it. The rule also reaches existing setups: if such a marketplace was added earlier, it stops loading.

*Self-hosted runner.* Git commands in lifecycle hooks now disregard hook folders and programs that are named in the runner's shared git files. Two kinds of remote need `GIT_ALLOW_PROTOCOL` in those hooks from this version on: local-path remotes and `git://` remotes. Teams that maintain runner lifecycle hooks should check which remotes those hooks contact.

*Code Review.* REVIEW.md instructions can be cut or left out of a review when they exceed a size limit. The Code Review check run now reports when that happened, and it names both the file and the limit.